A deployment pattern, in self-hosted Claude Managed Agents (beta), is a pair of answers. The first says how the worker claims work: always-on polling or webhook-triggered. The second says where each session runs: in process or in its own sandbox. Worker support varies. The Python, TypeScript and Go SDK workers can be always-on or webhook-triggered, while the `ant` CLI worker supports always-on polling but not webhook triggers. Both support a sandbox per session.